**`inference_geo` opts an agent out of default fallback**

`inference_geo` (`inferenceGeo` in Java and PHP, `InferenceGeo` in C# and Go) pins an agent's inference region in self-hosted Claude Managed Agents on the `anthropic` provider. Setting it has a side effect: the server does not request server-side model fallback by default for that agent. Every agent that doesn't pin a region gets the default, under which another Claude model can answer a request that a safety classifier declined.